**Page size when listing memories on Amazon Bedrock**

Up to twenty items come back per page by default when memories are listed through the Claude API beta on Amazon Bedrock. A caller can ask for any maximum between 1 and 100, although a request with `view=full` never gets more than 20 items on a page. The count covers `memory_prefix` rollup items as well as `memory` objects. The List Memories query parameter that controls this size is the optional `limit`.